**Claude Managed Agents building blocks as Terraform types**

Claude Managed Agents setup maps to these types in the Anthropic Terraform provider:

- Agent: `anthropic_beta_agent`
- Environment: `anthropic_beta_environment`
- Vault and its credential: `anthropic_beta_vault`, `anthropic_beta_vault_credential`
- Skill: `anthropic_skill`
- Memory store and memory: `anthropic_beta_memory_store`, `anthropic_beta_memory`
- Scheduled deployment: `anthropic_beta_deployment`

Each is created once, lasts across sessions, and belongs to the workspace that the provider acts in. Types with `beta_` in the name call beta APIs.